# What List Files returns

List Files is the endpoint of the Claude API's beta Files API that reports on stored files. A `GET /v1/files` request produces a paginated response with two top-level fields: `data`, an array of file metadata objects of type `BetaFileMetadata`, and `next_page`, a cursor that leads to the following page. One entry of `data` looks like this:

```json
{
  "id": "file_011CNha8iCJcU1wXNR6q4V8w",
  "created_at": "2025-04-15T18:37:24.100435Z",
  "filename": "document.pdf",
  "mime_type": "application/pdf",
  "size_bytes": 102400,
  "type": "file",
  "downloadable": false,
  "expires_at": "2025-05-15T18:37:24.100435Z",
  "scope": {
    "id": "id",
    "type": "session"
  }
}
```

Six fields describe every file. The `type` is always `"file"`. The `id` identifies the file uniquely, although the format and length of IDs may change over time. The creation time appears in `created_at` as an RFC 3339 datetime. The `filename` is the original name of the upload and holds 1 to 500 characters, `mime_type` holds 1 to 255 characters, and `size_bytes` gives the size in bytes.

Three further fields are optional. The boolean `downloadable` says whether the file can be downloaded, and its default is `false`. The `expires_at` field is the RFC 3339 moment at which the file expires and stops being available for download; null means that the file has no expiry. When a file was uploaded with `expires_in_seconds`, `expires_at` is the upload time plus that value.

Finally, `scope` is a `BetaFileScope` object, or null, that records the context in which the file was created. Its `type` is `"session"`, and its `id` is the ID of the scoping resource, such as the session ID.